Thirty days is the default look-back period when the CMS Coverage MCP connector is asked for recent activity in coverage determinations. The results include determinations that were recently updated as well as ones that were newly published. In the Healthcare MCP Tool Reference of Anthropic's Prior Authorization Review Skill, the tool for this purpose is `cms_whats_new`.